If a database reports that a column does not exist, the first step is to compare the names in the query with the names in the schema. A misspelling may be responsible, or the letter case may differ, which matters in PostgreSQL because quoted identifiers there are case-sensitive. Claude receives this guidance for "column not found" errors from the `sql-queries` skill, one of the skills in Anthropic's Data Analyst plugin (repository anthropics/knowledge-work-plugins).